**What do I put in the system prompt so Claude Fable 5.1 quits ending turns early? Short on prompt space.**

Anthropic recommends two system prompt additions that work together:

1. An autonomy block, which begins "You are operating autonomously." It tells Claude Fable 5.1 not to ask about work the user already requested and to actually perform the next steps it has stated.
2. A block headed "Delivering work," which establishes that the user's request defines the scope of what must be delivered.

Using both is the recommendation. When prompt length forces a choice, keep the autonomy block and leave out the "Delivering work" block, since the autonomy block alone retains most of the effect.